An IT director is deciding whether one tool could serve several teams. The incident responders want to dig into odd activity, while the department running the AI rollout wants numbers on how widely staff have taken it up.

The Origin plugin, listed in the Claude marketplace, names four use cases on its page. The first is investigating suspicious sessions, which fits the responders. The second is auditing AI usage for compliance. The third is hunting shadow AI, the usual term for AI tools used inside an organization without its approval. The fourth is building adoption reports, which fits the rollout team. All four rest on the same setup that the listing describes: Origin Analytics connects Claude to live endpoint telemetry from the organization's devices, and users ask Claude their questions in plain English.